**Annotated trace: three turns with thinking on Claude Haiku 4.5**

This trace follows a chess-coaching chat on the Claude API with thinking enabled and no tools. A thinking block is the reasoning Claude generates ahead of its text response. Claude Haiku 4.5 is a model on which the API strips previous thinking blocks.

```
Turn 1  input:  system, user 1
        output: thinking 1, text 1
Turn 2  input:  system, user 1, text 1, user 2
        output: thinking 2, text 2
Turn 3  input:  system, user 1, text 1, user 2, text 2, user 3
        output: thinking 3, text 3
```

**Note 1.** "Thinking 1" appears only in turn 1's output. Turn 2's input carries the earlier input and the text response without it. The app needs no filtering code: it can pass the blocks back unchanged, and the API removes them, which preserves token capacity for conversation content.

**Note 2.** Stripping affects later turns only. While it is generated, each block comes out of the `max_tokens` budget, counts toward rate limits, and counts toward the context window limit with the turn's other input and output tokens.

**Note 3.** The same shape holds for every Haiku model through Claude Haiku 4.5, Opus models before Claude Opus 4.5, and Sonnet models before Claude Sonnet 4.6. On Claude Haiku 5.5, Claude Opus 4.5 and later Opus models, and Claude Sonnet 4.6 and later Sonnet models, the blocks are kept by default, so "thinking 1" would appear in turn 2's input.

**Note 4.** Keeping or stripping is a per-model default. Thinking block clearing overrides it in either direction.